**We archived a couple of old service accounts, and now they don't show up at all when I list service accounts through the Claude API. Did archiving delete them?**

Their absence from the list is the default behavior of the List Service Accounts endpoint. It has an optional boolean query parameter, `include_archived`, which defaults to false, so archived service accounts are filtered out. Set it to true to see them:

```bash
curl "https://api.anthropic.com/v1/organizations/service_accounts?include_archived=true" \
    -H 'anthropic-version: 2026-10-21' \
    -H "Authorization: Bearer $ANTHROPIC_API_KEY"
```

The variable in the `Authorization` header must hold an OAuth access token with the `org:admin` scope, because this endpoint does not accept Admin API keys.